Every prompt in a marketing analyst's notebook ends in a question mark. "Could you maybe think about taglines?" is typical, and Claude's responses rarely take the shape he pictured.

The Claude Academy course "Claude with Amazon Bedrock" addresses this habit under directness, which is about how a request to Claude is structured. Two rules define it. Use instructions instead of questions, and start with a direct action verb such as "Write," "Create," or "Generate."

Applied to his notebook, the tentative question becomes "Generate ten taglines for a reusable water bottle." The verb arrives first and names the action, so Claude does not have to work out what the question was driving at. Directness is paired with clarity, meaning simple language and an exact statement of the task, and both belong in the prompt's first line.